`hc-adapt.js` resolves string-table references when a hillclimb `report.html` loads, in Claude Platform's eval report tooling. The table it reads is `strtab`, a map from keys to strings. Strings of 1 KB or more that repeat across transcripts are stored there once, and each occurrence becomes a reference of the form `"\u0001S:<key>"`. The field is part of the data embedded in `report.html` and is never present in `state.json`.

```ts
strtab?: { [key]: string }
```